**After I added `max_tokens` to my advisor tool, results started showing a `stop_reason`. What is it, and does the encrypted kind have it too?**

It reports why the advisor model's sub-call ended, and yes, both variants have it. In the Messages API's beta advisor tool, `advisor_result` (plaintext) and `advisor_redacted_result` (encrypted) each carry `stop_reason` when the tool definition sets `max_tokens`, and each omits it when that parameter is absent.

Expect `"end_turn"` in the typical case, and `"max_tokens"` when the advisor's output ran into your cap. The possible values match those of the top-level Messages API `stop_reason`. So even with `claude-opus-5-6`, whose advice your application can't read, you can see whether the cap was hit.